"Building on the AI exponential" is the title Anthropic gave its May 12, 2026 recap of Code w/ Claude SF 2026, the San Francisco edition of its annual developer conference. The recap said every session circled the same shift. In Anthropic's account, the distance between an idea and production software is narrowing, and the teams getting the most leverage are designing for the AI exponential rather than reacting to it.